**Which class does a Claude API failure raise in Ruby?**

A network failure in the Claude API Ruby SDK raises `APIConnectionError`, and a server-side status of 500 or higher raises `InternalServerError`. Among the 4xx statuses, 429 maps to `RateLimitError`, 422 to `UnprocessableEntityError`, 404 to `NotFoundError`, 403 to `PermissionDeniedError`, 401 to `AuthenticationError` and 400 to `BadRequestError`. For a broader `rescue` clause, Ruby offers two base classes, `APIStatusError` and `APIError`. Every one of these names is written with the `Anthropic::Errors::` prefix.